**Reply to a new teammate about the cache-warming script**

You asked why our cURL job sometimes skips a conversation. The job sends keep-alive requests, which are replays of the last Claude Messages API call that refresh the 5-minute prompt cache while a user is away. This is the command:

```bash
jq '.max_tokens = 0 | del(.stream)' last_request.json | \
  curl https://api.anthropic.com/v1/messages \
    -H "x-api-key: $ANTHROPIC_API_KEY" \
    -H "anthropic-version: 2026-10-21" \
    -H "anthropic-beta: $ORIGINAL_BETA_HEADER" \
    -H "content-type: application/json" \
    --data-binary @-
```

Our shell variable `ORIGINAL_BETA_HEADER` holds the `anthropic-beta` value of the call being replayed, and we include that line only when the original had one. Leaving it off would get the body's beta-gated fields rejected. We delete `stream` because streaming is not possible at `max_tokens: 0`.

The skips are deliberate, since the API refuses some bodies when `max_tokens` is 0:

1. Requests with `thinking.type: "enabled"`, structured outputs, or a forced tool choice. Our extraction feature relies on structured outputs, so it pays for the 1-hour cache duration and never enters this job. The default adaptive thinking on Claude Fable 5.1 and Claude Fable 5.2 does not trigger the rejection.
2. Requests carrying `compaction` as a top-level parameter. If the saved file is a compaction request from compaction on demand, we do not replay it.

You also noticed that the timer ignores when a response finished. The 5 minutes are measured from when a request starts, so the first replay leaves within 4 minutes of the previous request's start. The job repeats it every 4 minutes and quits when the user's next turn shows up or the session closes.